**`page` on Get Token Usage By Dimension**

`page` is the optional pagination parameter of `GET /v1/organizations/analytics/usage`, the beta Claude API endpoint that reports token usage by dimension. Its value is a string cursor taken from the `next_page` field of a previous response. The cursor is opaque, meaning a client passes it back exactly as received. The first request of a report has no earlier response to draw from and leaves `page` out.

```
GET /v1/organizations/analytics/usage?starting_at=2026-03-01T00:00:00Z&group_by[]=model&page=<next_page value>
```